**The `crossSessionInbound` and `dialogExpiry` settings**

`crossSessionInbound` and `dialogExpiry` are two settings that Claude Code 2.1.224 added alongside cross-session messaging, the ability of Claude Code sessions to message each other. The behavior that came with them depends on the receiving session. If that session is running with bypassed permissions, an incoming cross-session message is held until the user approves it. Messages addressed to other sessions are delivered automatically.